**Q: I keep seeing "PTC" mentioned alongside the Claude API. What is it, and what is it good at?**

PTC stands for Programmatic Tool Calling. With it, Claude writes code that calls your tools and processes their results inside the code execution environment, rather than making a round trip through the model for each tool invocation. It has two main strengths. First, it dramatically reduces context consumption on large, metadata-rich datasets, because the code can strip out irrelevant material before anything reaches the model's context window. Second, it optimizes workflows with sequential dependencies, where one call needs the result of an earlier one, because the code orchestrates those steps itself. Use it with tools that are safe to run programmatically and repeatedly without human oversight.